**I put my marketplace config in a shared folder and bring it into Claude Code with `--add-dir`. The fixed headers arrive, but the token command never fires. Is that a bug?**

That's the intended behavior. Claude Code ignores a `headersHelper` command (one that prints HTTP headers as JSON for archive downloads) when it's set in the settings of an `--add-dir` directory. This holds for a command on a marketplace `url` source and for one on an inline plugin entry, which is a plugin entry written directly in a settings file. Only that file's static `headers` are sent, which matches what you observed.

If the command belongs to a marketplace `url` source, declaring it in user settings, a `--settings` file, or a managed settings file on the machine makes Claude Code run it without asking.